**The steps that unblock a tool-paused session**

Whether the agent invoked a custom tool or a permission policy demands your sign-off, a Claude Managed Agents (beta) pause follows one sequence. First the call shows up as an `agent.tool_use`, `agent.mcp_tool_use` or `agent.custom_tool_use` event. Next you confirm it with `user.tool_confirmation` if confirmation is needed, and for an allowed custom tool you run it and return `user.custom_tool_result`. Work continues after every blocking call has been resolved. Confirmation is needed when the call's `evaluated_permission` field is `ask`; the field is named `EvaluatedPermission` in C# and Go and `evaluatedPermission` in Java and PHP.